A cloud administrator runs Claude Code through Google Cloud's Agent Platform. His team uses several models, and he needs requests for Claude Opus 4.8 alone to go to a different region while the others stay put.

Claude Code has one region override environment variable per model, each starting with `VERTEX_REGION_CLAUDE`. For Opus and Sonnet, the version comes before the family name, so he sets `VERTEX_REGION_CLAUDE_4_8_OPUS` to the region he wants. The endings that follow `VERTEX_REGION_CLAUDE` are:

- Opus: `_4_0_OPUS`, `_4_1_OPUS`, `_4_5_OPUS`, `_4_6_OPUS`, `_4_7_OPUS`, `_4_8_OPUS`, `_5_OPUS`, `_5_5_OPUS`, `_5_6_OPUS`
- Sonnet: `_3_5_SONNET`, `_3_7_SONNET`, `_4_0_SONNET`, `_4_5_SONNET`, `_4_6_SONNET`, `_5_SONNET`, `_5_5_SONNET`, `_5_6_SONNET`

Claude Opus 4 and Claude Sonnet 4 are written `4_0`, while Claude Opus 5 and Claude Sonnet 5 are written with a bare `5`.